**Must I always set `apiKey` or `authToken` on the Anthropic Java SDK client? A teammate's code sets neither and still works.**

The client always needs a credential to call the Claude API, but you don't always have to supply it through those two options. `fromEnv()` can find a credential from a CLI sign-in or from Workload Identity Federation, one of the platform's authentication options. Either of those could explain your teammate's setup.

```java
import com.anthropic.client.AnthropicClient;
import com.anthropic.client.okhttp.AnthropicOkHttpClient;

AnthropicClient client = AnthropicOkHttpClient.fromEnv();
```

When the client has no credential at all, the API returns a 401 error. If the same code fails that way on your machine, check that a credential is available there.